`input_type` is an argument that specifies what kind of input text is being passed: a "query" or a "document". It came up in the end-to-end evaluation of the Claude Cookbook guide "Retrieval augmented generation", published July 2, 2024, which builds a retrieval system for Claude on an in-memory vector database and embeddings from Voyage AI.